Writing a handler branch for failed vault credential refreshes is not enough to make those notifications arrive. Anthropic delivers a Claude Managed Agents webhook to an endpoint only if that endpoint is subscribed to the event's type, so the branch stays unused until `vault_credential.refresh_failed` is among the endpoint's subscriptions. The unit of subscription is the `data.type` value, which is the same field a handler inspects to tell events apart.